A content lead who doesn't write code notices awkward wording in her company's chat assistant and wants to fix it herself without risking live customers. Anthropic's arrangement for its buying agent, a Claude-powered sales chat, shows one way to divide that work. According to Carl Johnson, a sales development leader at Anthropic writing on September 30, 2026, one engineer built the initial agent on Claude Managed Agents (beta) in just a few weeks. Engineering owned the code. Sales and content leads reviewed and edited the system prompt, the agent's instructions, directly in the Console. Changes went to a staging agent first, so anyone could try a tweak before it reached customers. Johnson listed both the speed to production and the mix of technical and non-technical contributors among the reasons for choosing the platform.